**Q: We're planning to sign our Claude Enterprise contract in mid-November 2026. Still two full months of Claude Security credits?**

No, your second month would be cut short. The Claude Security launch offer ends at the end of the day on December 31, 2026 (UTC), even for an organization whose two months haven't finished. Organizations that sign up for Claude Enterprise after November 1, 2026 therefore won't get two full months.

New Enterprise organizations start the offer on their sign-up day, and each month runs to the same date in the following month. Signing on November 15 would give you a first month to December 15 and a second that stops when December 31 ends. Claude Security itself is in beta on Enterprise plans.